**Abandoned and repeated rounds in MCP MRTR**

A client may never come back after an MCP server asks it for information, and a server may need to ask more than once. The 2026-07-28 specification accounts for both situations. Servers are forbidden from counting on the requested inputs being supplied or on the original request being sent again. They are also permitted to answer a second or later attempt with another request for input, continuing until the information is sufficient. The response used in each round is `InputRequiredResult`, part of Multi Round-Trip Requests (MRTR).